Pulling key metrics from a quarterly report into JSON can be done with one prompt that draws on five techniques. It states exactly what to extract, explains that the data is for automated processing, and shows an example structure with the fields `revenue`, `profit_margin` and `growth_rate`. It allows uncertainty with "If any metric is not clearly stated in the report, use null rather than guessing." and controls format with "Begin your response with an opening brace: {". The prompt illustrates choosing the right combination of techniques over using them all, in Anthropic's November 10, 2025 article "Best practices for prompt engineering for 2026".